Hoping to make the **Events** tab appear in the MCP Inspector web client, Sofia added an entry about events to her server's published JSON description. The tab bar did not change.

She edited an `extensionsInfo` entry in a Server Card, the static document that describes a remote MCP server. The Inspector, since version 2.21.0, lists such entries under **Extensions info** with a **Trusted** or **Untrusted** badge, but an entry never enables a feature and never hides one. Extension support is decided by the capabilities that the server negotiates.

So Sofia's fix belongs in the server. The **Events** tab shows on a modern-era connection to a server that declares the Events extension, and she needs the running server to declare it.